An agent that should never have a particular tool needs that tool disabled, which removes it from the agent entirely. An agent that should keep the tool, with control over when its calls run, needs a different setting. In the Claude Managed Agents beta that second job belongs to the permission policy, which acts on enabled tools and does not take any of them away.